A model's unique identifier and its human-readable name are separate values in the Anthropic Terraform provider: `id` holds the first and `display_name` the second. Alongside them sit three dates (`created_at`, `deprecated_at`, `retires_at`), two token limits (`max_input_tokens`, `max_tokens`), and the `line`, `model_lifecycle` and `capabilities` attributes. All ten are read-only and appear on every entry of `items` in the `anthropic_models` data source.

```hcl
data "anthropic_models" "list" {}

output "names_by_id" {
  value = { for m in data.anthropic_models.list.items : m.id => m.display_name }
}
```